Two kinds of Claude response shouldn't be stored in the conversation when you run async tools, which answer slow calls as running, on the Claude Messages API. One has no content, and the loop skips appending it to `messages`. The other stopped early, for instance at the token limit, where a tool call may be cut short. The loop omits that response and also exits. To detect an early stop, check whether `stop_reason` is something other than `tool_use` or `end_turn`, such as `max_tokens`.

```python
# Python
stopped_early = response.stop_reason not in ("tool_use", "end_turn")
empty = not response.content
```